**How Claude participates is unchanged by a mention**

The **How Claude participates** setting of a Slack channel stays as it is when Claude Tag answers a mention. A channel set to **Only when @-mentioned** therefore gets an answer to the mention and still no unprompted replies afterward. Open the channel's Configure page to see the current option. If it shows **Only when @-mentioned**, change it to **Respond automatically** by asking Claude in Slack, on the Configure page, or through an Owner or Claude Tag admin in Claude Tag admin settings.